Saving a pagination cursor for tomorrow's run is risky after a 503 from the Compliance API local session endpoints. A saved list token will still be accepted past 24 hours, yet it gets re-evaluated against the current retention boundary and may pass over sessions. A saved messages cursor stops being valid 24 hours after the first page of its walk. Both problems have the same remedy: on the later run, begin from the start and omit the `page` parameter.